**Still learning the platform. When Claude writes notes to files and reads them in a later chat, what is that feature called, and where does it stand on HIPAA?**

The feature is the memory tool, and it is HIPAA eligible. The status applies when you use it as the `memory` tool on `/v1/messages`, the endpoint of the Messages API. Claude requests operations on files under `/memories`, and your application executes them against storage that you control. The HIPAA entry is Eligible with no further detail attached. Zero data retention is a separate status: the memory tool is eligible there too, but with restrictions that apply to Covered Models.